`cms_contractors` and `cms_states` are two listing tools in the CMS Coverage MCP connector. `cms_contractors` lists Medicare Administrative Contractors and their jurisdictions, and it can be filtered by state or contract type. `cms_states` lists the valid state codes for use in other CMS tools. Both are described in the Healthcare MCP Tool Reference of Anthropic's Prior Authorization Review Skill.